A game studio's localization agent stores trace data in a table with one row per turn. Inserts succeed for most jobs, yet some fail with a duplicate-row error, and those are always the jobs where the session went idle at `requires_action` partway through.

The table's design assumes one span per turn, which doesn't hold for Claude Managed Agents sessions with async tools (beta header `managed-agents-2026-04-01`). In the OpenTelemetry trace, a turn that goes idle at `requires_action` has more than one turn span. The cause is that each turn span covers a single period of the `running` status, and the idle pause separates one period from the next.

The studio should store one row per turn span and let several rows belong to the same turn. The additional spans are correct output, so discarding them as duplicates would lose part of the turn.